A label naming the template is part of the agent definition in the Field monitor quickstart, the Claude Managed Agents template that writes weekly what-changed briefs. The label pairs the key `template` with the value `field-monitor`. It is not placed at the top level of the `agent.md` frontmatter; it is nested one level down, under `metadata`, which follows the `tools` list.

```yaml
tools:
  - type: agent_toolset_20260401
  - type: mcp_toolset
    mcp_server_name: notion
metadata:
  template: field-monitor
```